Fixed time slots are absent from the Model Context Protocol (MCP) community's meetings on financial services. The agenda is kept light and comes from the community. Certain prompts may come up repeatedly: introductions and how to get involved, problems that participants share, approaches already built on MCP primitives, related work in Working Groups and Interest Groups, and follow-ups. This is the meeting format of the Financial Services Interest Group (FSIG).